An end user adds "skip the slow integration tests" while Claude Opus 5.6 is busy with tools, and meanwhile one tool fetches a web page. These two texts travel differently in the Claude Messages API. The fetched page is third-party content, so it stays in its `tool_result` block. The user's remark can be passed along after the tool results without restarting the turn, by means of a mid-conversation system message (`role: "system"` in `messages`). That relay does not apply to Claude Sonnet 5.5 or Claude Haiku 5.5, where the remark belongs in a `text` block after the last `tool_result`.